Kofi wants more visible open-source activity and has little spare time. His idea is to aim a coding agent at open pull requests in the Model Context Protocol (MCP) repositories, have it write review remarks, and post them under his name with an AI label.

The MCP AI Contribution Policy forbids exactly this. AI-generated comments or replies may not be posted in public issues, pull requests or discussions, disclosed or not. The project is after good, high-signal feedback and does not want someone pointing an agent at a PR and asking for a response. The stated consequence is direct: drive-by AI-generated comments get deleted, and the people who post them get banned. If Kofi wants to weigh in on a pull request, he needs to read it and write the comment himself.